A two-person startup has one founder who works with Claude and another who works with Codex, and they want a single setup step that writes down what their project is and which limits coding agents must respect. Harness Loop by Thinh Le, a plugin in the Claude plugin marketplace, provides a command for this. One of them runs it inside the project:

```
npx @thinhledev/harness init
```

According to the plugin's listing, the command records the project's facts and guardrails, and it also sets the project up for Codex, so the second founder is covered by the same step. Guardrails come up again later in the plugin's five-stage process of UI design, technical design, write, review and verify: the reviewer agent, which owns stage 4, reviews a change set for guardrail breaches among other things.